A second self-hosted Claude Managed Agents deployment must not reuse the first one's issuer or signing key when it uses workload authorization grants, the beta feature that gets each agent an OAuth access token. Possession of the key lets its holder sign as any agent, and a leaked copy stays usable for as long as even one authorization server has not dropped it. The issuer and key settings for a deployment are found under `agent_identity` in its settings file.